**Claude Tag watching and fixing a pull request**

Claude Tag, Claude working from Slack on GitHub repositories granted to a channel by an admin, can watch a pull request and respond to what happens on it. As CI failures, review comments, and change requests come in, Claude addresses them, and it continues until the pull request is ready to merge. Approving and merging remain the person's job. If Claude must not merge, turn on branch protection rules that restrict who can merge.